**Digging through request logs from late July 2024, I see an `anthropic-beta` header on our Claude Sonnet 3.5 calls that produced long reports. Why would we have added that?**

Your team was most likely opting in to longer responses. On July 15, 2024, Anthropic introduced a beta header for the Claude API that let Claude Sonnet 3.5 generate outputs up to 8,192 tokens in length. The full header line was:

```
anthropic-beta: max-tokens-3-5-sonnet-2024-07-15
```

The date at the end of the value matches the day it was released. If your logs show that value, it explains the long reports. The header was specific to Claude Sonnet 3.5, and it stopped being necessary on August 19, 2024, when 8,192-token outputs on that model left beta.